`[Environment]::GetEnvironmentVariable('PATH', 'User')` prints the saved User PATH in Windows PowerShell. It helps when `claude` is still not found in a new terminal after you added the Claude Code install folder. Look for `.local\bin` in the output, and if it's missing, repeat the two PATH commands:

```powershell
$currentPath = [Environment]::GetEnvironmentVariable('PATH', 'User')
[Environment]::SetEnvironmentVariable('PATH', ("$currentPath;$env:USERPROFILE\.local\bin" -replace ';+', ';').TrimStart(';'), 'User')
```

Another cause is a terminal that runs inside an editor. Such a terminal takes its PATH from the editor, so quit and reopen the editor.